A nightly job at a music-catalog tagging company will compare its record-label clients with Anthropic's list of companies that qualify for no data retention. The engineer tested the code while signed in on a laptop and isn't sure how the scheduled job should log in.

Claude Platform names a credential for each case in the end-customer eligibility check for zero data retention (ZDR). A person working on their own machine uses CLI sign-in, which suits the laptop tests. A workload such as the nightly job uses a Workload Identity Federation token with the `workspace:developer` scope. In both cases the credential needs the developer role or higher. The engineer should set up the federation token with that scope for the job. If the list request returns a 404 error, one thing to check is that the credential belongs to the organization that serves the end customers.